A Mac user who wants Claude to work with their text conversations, whether sending a new message, reading existing ones or managing them, needs a link between Claude and Apple's Messages app. The Claude marketplace on claude.com offers one: an extension that lets Claude interact with the macOS iMessage app. Its name is Read and Send iMessages.